A landscaping contractor keeps his books in MYOB and assumes that an AI business overview will only work properly for QuickBooks users. He also wants to know which currency the figures will appear in.

In Anthropic's Small Business plugin, the business-pulse skill fills its Cash & Finance section from whichever ledger is connected. MYOB, NetSuite, QuickBooks, Xero and Zoho Books are treated as peers. The skill's reference file, data_sources.md, lists the QuickBooks table first only because it is the longest; the Xero, NetSuite, MYOB and Zoho Books tables map the same metrics to their own tools, with notes where a ledger lacks one. MYOB, for instance, has no cash balance.

As for currency, amounts carry the business's currency code, and the skill's thresholds are expressed in that same currency. His MYOB ledger feeds the pulse on equal terms.